**`limited` vs `unrestricted` on a vault credential: which?**

*Short version please. Claude Managed Agents, environment-variable credential, `networking` field.*

Choose `limited` whenever you can name the domains. The field accepts two types:

```json
{"type": "limited", "allowed_hosts": ["api.notion.com"]}
```

```json
{"type": "unrestricted"}
```

The setting governs which outbound hosts the real secret can be substituted for when a request leaves the sandbox. `limited` is strongly recommended, because it prevents the key from ever going to an unauthorized host. `unrestricted` is the fallback for cases where the domains can't be enumerated in advance. Either way, this field doesn't grant network access: the environment must also let the agent reach the domain.